**Q: What if a step fails during a Research Only run of the clinical trial protocol skill? Do I lose the work?**

The skill is written to preserve it. When a step fails in the Research Only workflow of the clinical-trial-protocol-skill (anthropics/life-sciences repository), the instructions tell Claude to ask you whether to retry or exit, and to save the current state so the work can be resumed. That workflow consists of Step 0, collecting intervention information, and Step 1, clinical research and FDA guidance. On a later run, the skill loads `waypoints/intervention_metadata.json` if it exists, checks whether Steps 0 and 1 are already complete, and skips any that are.